How much a lost cache entry hurts, compared with a hit, depends on the Claude model. Most models bill a prompt cache read at 0.1x base input price. Claude Opus 5.6, Claude Opus 5.5, Claude Sonnet 5.6 and Claude Sonnet 5.5 bill 0.05x. Claude Fable 5.2, Claude Fable 5.1 and their Mythos counterparts bill 0.025x, the lowest rate, so an extra read costs almost nothing while a miss looms large. That spread is the reason keep-alive requests, which reread an entry to reset its timer, pay off on the Fable and Mythos models named here.